**Q: Switching our Claude Enterprise provisioning mode to SCIM. Existing users stay put, right?**

Only those in your identity provider (IdP) directory stay. Changing the provisioning mode to SCIM in a Claude Enterprise organization triggers a manual sync immediately. That sync removes any member who is not in your IdP directory and adds any member who is in it.

Before you change the mode, confirm that all existing members appear in the IdP directory. For example, a colleague who is in your Claude organization today but missing from the directory would be removed. After the switch, wait for this initial resync to finish before you configure group mappings, which set members' roles and seat tiers from their groups.